An organization on Claude Platform (Claude Console) cannot list a Plugin's versions over the API, and the same is true of any organization with HIPAA readiness enabled. Access requires a Claude Enterprise organization without HIPAA readiness turned on. This rule belongs to the Plugins API as a whole, so it applies to the List Plugin Versions call at `GET /v1/organizations/plugins/{plugin_id}/versions`.